# Code Review: Claude Fable 5.1 Model IDs Across Platforms

A pull request added this Python constant for a service that runs on several clouds:

```python
MODEL_ID = "claude-fable-5-1"  # used on every platform
```

**Comment 1 (blocking).** This string is right on five platforms: the Claude API, Microsoft Foundry, Claude Platform on AWS, and both the Google managed and Anthropic managed versions of Claude Models on Google Cloud. It is wrong for Amazon Bedrock, which has two IDs of its own. Please replace the constant with a lookup:

```python
FABLE_5_1_IDS = {
    "claude_api": "claude-fable-5-1",
    "foundry": "claude-fable-5-1",
    "claude_platform_on_aws": "claude-fable-5-1",
    "google_cloud_google_managed": "claude-fable-5-1",
    "google_cloud_anthropic_managed": "claude-fable-5-1",
    "bedrock": "anthropic.claude-fable-5-1",
    "bedrock_runtime": "global.anthropic.claude-fable-5-1",
}
```

The dictionary keys are our own labels. Note that Claude Platform on AWS uses the bare ID, while the two Bedrock entries carry prefixes.

**Comment 2 (discussion).** Why are we starting on Claude Fable 5.1? It came out on September 1, 2026 and is now a legacy model. We can still call it, since its status is Active (legacy) and it will not retire before September 1, 2027. Anthropic does suggest considering a move to Claude Fable 5.2, the current Fable model, so please open a migration ticket.

**Comment 3 (scope).** The pull request description proposes adding Claude Mythos 5.1 next. That model matches Claude Fable 5.1 in capabilities, specifications and pricing, and it is offered only to organizations verified through Anthropic's verification programs, such as the Cyber Verification Program. Getting it means applying to the program that covers the use case or contacting an Anthropic, AWS, or Google Cloud account team.